Calendar events and scratchpad notes each have their own small group of tools that Claude can call. For notes there are two, `search_scratchpad_notes` and `get_scratchpad_note`. For the calendar there are three, `resolve_calendar_link`, `search_calendar_events` and `get_calendar_event`. Both groups come with the Wispr Flow integration, which connects a user's Wispr Flow account to Claude and appears in the Claude marketplace.